**Managing Cashfree payments by talking to Claude**

Users who want to manage their Cashfree payments ecosystem through natural conversation can connect Claude to Cashfree. The integration that provides this link appears on the Claude marketplace under the tagline "Your All in One AI Assistant". Its name there is simply Cashfree, and its page is claude.com/marketplace/plugins/cashfree.